To follow what the agent container is doing while CloudWatch logs may be missing, a deployer can watch the comments on the GitHub issue. The container writes them by calling the API directly. Until the CloudWatch logging problem is resolved, these comments rank as "the most reliable observability channel," in the words of LEARNINGS.md, the deployment notes kept in the archived, no longer maintained GitHub repository anthropics/riv2025-long-horizon-coding-agent-demo.